**Delete a Vault: success response**

Delete a Vault, the beta Claude API endpoint at `DELETE /v1/vaults/{vault_id}`, answers a successful call with HTTP status 200 and a JSON body such as this one:

```json
{
  "id": "vlt_011CZkZDLs7fYzm1hXNPeRjv",
  "type": "vault_deleted",
  "vault_id": "vlt_011CZkZDLs7fYzm1hXNPeRjv"
}
```

The body names the deleted vault in `vault_id` and repeats the same ID in the deprecated `id` field, while `type` is `"vault_deleted"`.